**`subscriptions/listen` for MCP resources**

In Model Context Protocol (MCP) version 2026-07-28, `subscriptions/listen` is the request that a client sends to watch specific resources for changes. The client lists the URIs of those resources in the `resourceSubscriptions` filter, and the request returns a stream of update notifications. Whenever a watched resource changes, the server delivers `notifications/resources/updated` on that stream. Servers that support these per-resource updates declare `"subscribe": true` in their `resources` capability.